**Decision Guide: Naming and Grouping Commands in a Claude Code Plugin**

These questions follow the advice in the command-development skill of the plugin-dev plugin (`anthropics/claude-plugins-official`). Because a plugin command is named after its Markdown file, choosing a filename is choosing the command name: `plugin-name/commands/foo.md` shows up in `/help` as `/foo` with the label "(plugin:plugin-name)".

**Does the name say what the command does?** The guidance asks for names that are descriptive and action-oriented. `/analyze-performance` passes as a descriptive action and `/docker-compose-up` passes for its clear purpose. `/do-stuff` fails as not descriptive, and `/run` fails as too generic.

**Could the name collide with a common command?** Authors are told to avoid such conflicts, and `/test` is the example of a name that conflicts with a common one.

**Does the name have several words?** If so, join them with hyphens, as all three approved examples do.

**Would a prefix help make it unique?** The guidance says to consider prefixing the plugin's name. `/mylyn-sync` is listed as a good name for its plugin-specific prefix. This point is a suggestion to weigh, phrased as "consider."

**How many commands does the plugin ship?** At 5 or more, the skill's reference advises sorting the files into subdirectories of `commands/`, which act as namespaces and keep related commands together. Its example places `security.md` and `style.md` in a `review/` folder and `staging.md` and `prod.md` in a `deploy/` folder.